**Decision guide: which Wrike tool fits the request?**

The Claude marketplace lists Wrike as a plugin (claude.com/marketplace/plugins/wrike) that opens a Wrike workspace to Claude for planning, prioritising, updating and tracking work. Its tagline reads "Manage, update and move work forward from Claude". This guide sorts several of the plugin's tools, meaning its named operations, by the kind of request that their names suggest.

**Is the request about a discussion on an item?** Reading the existing comments corresponds to `get_item_comments`. Adding a new one corresponds to `create_item_comment`.

**Is it about a person?** Two tools concern users: `get_users` and `search_users`.

**Is it about an approval?** The plugin lists `get_approvals` and `search_approvals`. Both names describe retrieval or search.

**Is it about how work is typed, described or staged?** Three lookup tools apply. Custom item types are found with `search_customitemtypes`, the custom fields of items with `search_item_customfields`, and workflows with `search_workflows`.

**Should a new item start from a blueprint?** The plugin has two blueprint tools. `search_blueprints` is the one for finding a blueprint, and `create_item_from_blueprint` is the one for producing an item from it.

**Does the work go through a request form?** Four tools cover request forms, and their names read as successive stages:

1. `search_requestforms` to find a form.
2. `get_requestform` to retrieve it.
3. `prefill_requestform` to fill it in ahead of submission.
4. `submit_requestform` to send it.

A request can span more than one branch. Someone who wants to read the comments on an item and then check an approval would need tools from the first and third questions.